**Q: I expected the model's reply in a flagged-message record to be a plain string. Is it?**

It is a Message object. In the example response for Get Review Item, part of the Claude API's beta Compliance API, `details.content.response` has `"type": "message"` and `"role": "assistant"`, with fields such as `id`, `container`, `content`, `context_management`, `model`, `stop_reason`, `stop_sequence`, `usage`, `incomplete_content` and `input_transformations`. The reply text sits in a block of its `content` array:

```json
"content": [
  {
    "citations": null,
    "text": "Hi! My name is Claude.",
    "type": "text"
  }
]
```

Thinking blocks and unpublished fields are left out. `response` is null when no response was stored, for example because the client disconnected.